Up to two years is how long Anthropic keeps, in secure storage, the Claude Code sessions that organizations have volunteered to share, and leaving later does not remove that retention period. When such data goes into model training, Anthropic does not associate it with other customer information. Both terms belong to the Development Partner Program, the optional program through which eligible organizations contribute to improving Claude.